Step 4 of the plan-payroll skill in Anthropic's Small Business plugin closes the loop with one recap in a fixed order:

1. The cash verdict.
2. What reminders were sent and to whom.
3. The projected position if the reminders convert.
4. The staged run: headcount, total hours, total gross, cash leaving the account, pay date and any flags left open.